**Decision Guide: Which Claude Code GitHub Action Roadmap Item Matches a Need?**

The Claude Code GitHub Action brings Claude Code to GitHub pull requests and issues. During its beta, Anthropic's ROADMAP.md in anthropics/claude-code-action set out features planned for `v1.0`. The entries below pair a need with the item that addressed it. Each describes a plan that was subject to change.

**The team wants to decide what Claude is told at the start.** The matching item is customizable base prompts, which promised full control over Claude's initial context. Users would be able to replace the default prompt entirely and still reach key contextual data through template variables such as these:

```
$PR_COMMENTS
$PR_FILES
```

**The environment does not require signed commits.** Look to the ability to disable commit signing, an option to turn off GPG signing where it is not required. With it, Claude could commit using normal `git` bash commands. According to the roadmap, this would likely become the default behavior once added.

**Another workflow or an outside service should start Claude.** That case falls under planned support for two events, `workflow_dispatch` and `repository_dispatch`, which would dispatch Claude on events triggered via API from other workflows or from other services.

**A task spans more than one repository.** Cross-repo support was the relevant plan: enabling Claude to work across multiple repositories within a single session.

None of these four entries is struck through in the roadmap.